**Worked example: citing FTC entries after the currency watch has gone stale**

Suppose a skill in the product-legal plugin of Anthropic's claude-for-legal repository reads `references/currency-watch.md` on September 10, 2026, while drafting a launch review that mentions two Federal Trade Commission (FTC) topics.

**Step 1: check the date first.** The last-verified date is 2026-05-10, which is more than 90 days earlier, so the file is stale. Its instructions supply the wording for this case: "The currency watch was last verified [date] — [N] months ago. I'm using it as a checklist of areas to search, not as a source of current status." Here the date is 2026-05-10 and N is 4. The file's reason is that a stale list looks current while being wrong, which makes it worse than having none.

**Step 2: verify each entry before relying on it.** The "click to cancel" rule, filed under dark patterns and negative options, was already marked for a status check in May 2026. A neighboring entry says the endorsement guides on influencer disclosure, fake reviews and testimonials were updated in 2023. Another reports that under AMG Capital (2021), §13(b) gives no authority for monetary relief, leaving the FTC with §19 or administrative process and changing the settlement calculus. With the file stale, these need verification too.

**Step 3: annotate the review.** Wherever the launch review cites a rule, effective date or enforcement posture, it should carry this note: "This area moves — verify at [source]. See `references/currency-watch.md`."

**Step 4: maintain the file.** If the checking leads someone to update an entry, that person also updates the last-verified date at the top.